A developer who wants the upcoming events report from the Zoom Meetings API sends a GET request to `/report/upcoming_events`, the operation called `reportUpcomingEvents`. Fetching the history meeting and webinar list takes a GET to `/report/history_meetings` instead, whose operation ID is written `Gethistorymeetingandwebinarlist`. These two Reports endpoints appear in `meetings.md`, the inventory that the Zoom plugin in anthropics/knowledge-work-plugins mirrors from Zoom's official API Hub OpenAPI document.

```http
GET https://api.zoom.us/v2/report/upcoming_events
GET https://api.zoom.us/v2/report/history_meetings
```